**I opened `change.md` with a `# Shorter system prompt` heading, expecting it to label my variant in the eval report from `/claude-api build-eval`. A different sentence showed up. Why?**

Headings are skipped. For a non-baseline variant, the report builder takes the first non-heading line of `change.md` as the variant's one-line description, so you are seeing the first line of text below your heading. Put the friendly name on that line:

```markdown
# Change notes
Shorter system prompt
Removed the repeated instructions to see whether scores hold.
```

Here the description becomes "Shorter system prompt". This line is the right home for a human-readable name, because the directory has to stay `v<N>` (`v1`, `v2`, ...). A descriptive directory name such as `v1-better-prompt` gets the variant silently ignored.